A team running Managed Agents sessions in the Default Workspace on Claude Platform cannot count on the workspace spend limit to capture all of that activity. Those sessions are one example of usage that the workspace-level limit may miss there. To have such usage covered by a spending cap, rely on the limit set one level up: the organization's spend limit.